**Q: Grip Security and Claude: supported?**

Yes. Grip Security integrates with the Claude Compliance API to deliver three things for Claude: SSPM (SaaS security posture management) checks, remediation, and AI agent visibility.

The Compliance API is the interface that security and compliance platforms build on so teams can monitor Claude activity within the tools they already use. It is available to Claude Enterprise plans and Claude Platform customers. In a Claude Enterprise organization, only the Primary Owner can enable it, from Organization settings > API. An access key is created on that page by clicking "+Create key" under Keys, and the Grip Security setup guide explains how to set up the integration.